**I'm new to these financial-services templates. The Valuation Reviewer README mentions steering events but doesn't list any. Where are they?**

They are in a file named `steering-examples.json`. The README for the Valuation Reviewer managed-agent template in anthropics/financial-services has a "Steering events" heading, and it points you to that file instead of listing the events inline. Open `steering-examples.json` for the `valuation-reviewer` template to see them. This is the repository's general pattern: its cookbooks README says each managed-agent template ships with a `steering-examples.json` alongside a per-agent README covering its security tier and handoffs.